**Managed Agents resources that `terraform destroy` deletes**

In the Anthropic Terraform provider, `terraform destroy` deletes these Claude Managed Agents resources rather than archiving them:

| Resource | Result of destroy |
| --- | --- |
| `anthropic_beta_environment` | The environment is deleted. |
| `anthropic_beta_vault` | The vault is deleted. |
| `anthropic_beta_vault_credential` | The credential is deleted. |
| `anthropic_beta_memory` | The document is deleted. |
| `anthropic_skill` | The skill and all of its versions are deleted. |
| `anthropic_beta_memory_store` | The store is deleted, unless it's archived. |

The `beta_` types call a beta API. Where a resource has deletion protection turned on, destroy stops with an error.